**I'm building a little terminal chat on Claude Managed Agents in Rust. Which event holds the words I should show the user?**

That's `AgentMessage`, a variant of `BetaManagedAgentsStreamSessionEvents` in the beta sessions API. Its `content` field is a list of content blocks, so walk the list and pick out the text ones. An `if let` on `BetaManagedAgentsAgentMessageContentBlock::Text` does that, and it passes over any block of another type without extra code. The string itself is in `block.text`.

```rust
use anthropic::types::beta::sessions::events::{
    BetaManagedAgentsAgentMessageContentBlock, BetaManagedAgentsStreamSessionEvents,
};

if let BetaManagedAgentsStreamSessionEvents::AgentMessage(message) = event {
    for block in message.content {
        if let BetaManagedAgentsAgentMessageContentBlock::Text(block) = block {
            println!("{}", block.text);
        }
    }
}
```

In this snippet `event` is one item returned by `stream.try_next().await?` on the session's event stream.